**Turning a Claude Code plugin off and on, then removing it at project scope**

Say you want to switch off a plugin identified as `formatter@your-org` (plugin name, then marketplace name), switch it back on, and finally remove it at project scope, all without starting a Claude Code session. User scope is the default for removal, so the project has to be named with a flag. The shell sequence is:

```bash
claude plugin disable formatter@your-org
claude plugin enable formatter@your-org
claude plugin uninstall formatter@your-org --scope project
```